**Q: I assume the example Zoom chatbot in the Zoom plugin is one big server file with everything in it. Is that right?**

No, the code is split across several files. The chatbot setup guide in the partner-built Zoom plugin for Claude (anthropics/knowledge-work-plugins) has a `server.js`, a webhook route, and three utility files for authentication, messaging and validation:

```
my-zoom-chatbot/
├── .env
├── .env.example
├── package.json
├── server.js
├── routes/
│   └── webhook.js
└── utils/
    ├── auth.js
    ├── chatbot.js
    └── validation.js
```

To create the project, you make the directory, initialize it with npm and install three packages, which are `express`, `dotenv` and `node-fetch`:

```bash
mkdir my-zoom-chatbot
cd my-zoom-chatbot
npm init -y
npm install express dotenv node-fetch
```